Wei opens his editor to start the day, launches Claude Code from it, and gets `Subprocess initialization did not complete within 60000ms`. He searches for the text among API errors and finds no match.

The message belongs to a separate category called wrapper and IDE errors. The program that launches Claude Code prints these; Claude Code itself does not. Other messages in the category include:

- `Claude Code process exited with code N`
- `Claude Code didn't finish starting in time`
- `The connection to Claude Code ended before this message completed`

This category is an exception. Claude Code's other runtime errors and recovery commands apply across the CLI, the Desktop app and cloud sessions, since all three wrap the same Claude Code CLI. Wei looks under "Wrapper and IDE errors" in the Claude Code error reference, knowing that his launching program printed the line.